**Reading any claude.ai project by ID through the same endpoints**

Code that reads Claude Enterprise projects through the Compliance API needs no separate set of read endpoints for each kind of project. Whatever ID the project list returns can be passed to any chat, file, or project endpoint that reads a project by ID, such as List project attachments. This holds for classic chat-bundling projects, identified by `claude_proj_` IDs, and for Claude-coordinated projects in the new projects experience, identified by `chan_` IDs.